### Activity Feed works, file endpoints give 403. Same key. What gives?

*It's a Console Admin API key, if that matters.*

It does. On the Compliance API, a 403 from a chat, file, or other content or directory endpoint means the key is missing the scope that the endpoint family requires, and the error message names that scope. File endpoints need `read:compliance_user_data`. A Console Admin API key can't carry it; only a Compliance Access Key created in claude.ai can.

Have the primary owner or an organization owner create a Compliance Access Key with `read:compliance_user_data` and use it for the file calls. If your organization is a standalone Claude Console organization with no parent, it can't create that key type, and the content endpoints aren't available to it.